Zoom Server-to-Server OAuth, the flow for backend automation without user interaction, issues access tokens that expire after 1 hour, according to the zoom-oauth skill in the partner-built Zoom plugin (anthropics/knowledge-work-plugins). The flow has no separate refresh step, so the app requests a new token when the old one runs out. The example token response has five fields and no refresh token:

```json
{
  "access_token": "eyJ...",
  "token_type": "bearer",
  "expires_in": 3600,
  "scope": "user:read:user:admin",
  "api_url": "https://api.zoom.us"
}
```